**What "Anyone with the link" shows outsiders**

"Anyone with the link" shows a Claude artifact to people outside your organization or not signed in, but parts that use connected apps or Claude don't work for them, and they can't see or add comments. On Pro, Max, and Ultra plans, "outside your organization" means anyone other than you. If the artifact saves information, outsiders can read it once they sign in to Claude but can't change it. Signed-out visitors can't see it, so an artifact that keeps most of its content there shows them little or nothing until they sign in.